`CLAUDE_CODE_EMIT_SESSION_STATE_EVENTS=1` is the setting that lets a Python Agent SDK app follow a session between turns. With it set, read `message.data["state"]` on each `SystemMessage` whose `subtype` is `session_state_changed`. Iterate with `receive_messages()` to get these messages. `receive_response()` stops at the `ResultMessage`, and a `session_state_changed` message can follow that result.

```python
if isinstance(message, SystemMessage) and message.subtype == "session_state_changed":
    print(message.data["state"])
```